**Writing a handler that doesn't assume alternation**

Code that expects failure and recovery notices for a customer-owned storage bucket to strictly alternate can be wrong. Either notice can go missing, which can leave two consecutive failures or a recovery with no failure ahead of it. Quiet after a failure doesn't show health either, because a bucket that keeps failing Anthropic's daily check triggers no resend. The notices are `external_storage.failed` and `external_storage.recovered`, from Claude API organization webhooks (beta).